An infrastructure engineer worries that an old, parked sandbox might carry looser rules than her team now wants, and that a returning session would simply reuse it. The `verify <file>` call of `ON_WORK_HOOK`, the custom policy program supported by the claude-quickstarts NVIDIA OpenShell demo, exists for this check. `on-work.sh` makes the call before restarting a stopped sandbox, before reusing a running one, and right after creating a new one. `<file>` holds the policy the gateway reports for that sandbox.

The exit code decides the outcome. Zero means use the sandbox. One means delete it, including `/workspace`, and build a new one, so files the agent saved there are lost; a freshly created sandbox that gets this answer refuses the session instead. Every other exit code refuses the session.